**`programs.cyber`: active status with inactive tiers**

`programs.cyber` reports a Claude API user profile's standing in the Cyber Verification Program. Its `status` can be `"active"` while tiers `a` (Specialized Access), `b` (Red Team Access) and `c` (Defense Access) are all inactive and `requirements` is `null`. That combination means the profile has only the program's access to earlier models, which is not a tier. Code must read the tier it needs. The Create User Profile example response shows it, with `efs` (Enterprise Frontier Safeguards) `null`:

```json
"programs": {
  "cyber": {
    "requirements": null,
    "status": "active",
    "tiers": {
      "a": {"status": "inactive"},
      "b": {"status": "inactive"},
      "c": {"status": "inactive"}
    }
  },
  "efs": null
}
```

`programs` is absent under `user-profiles-2026-09-04` and earlier beta headers.